Hana has written a YAML file listing which tokens may go to which hosts, and it is sitting in her home directory. Copying it with `cp` would leave the ownership to chance. She wants the proxy's account to read the file without being able to rewrite its own rules.

This is the secrets file, `secrets.yaml`, of the self-hosted Agent Proxy for Claude Code. On the proxy's Linux VM, one command installs it so that the proxy's account can read it but not change it:

```bash
sudo install -m 640 -o root -g agent-proxy secrets.yaml /etc/agent-proxy/secrets.yaml
```

Her colleague, whose proxy runs in Kubernetes, puts the file in a ConfigMap instead. He runs this from the folder that contains the file, substituting the proxy's cluster context and namespace:

```bash
kubectl --context '<context>' -n '<namespace>' create configmap agent-proxy-secrets-file --from-file=secrets.yaml
```